**Q: There's a write scope showing under User consent on M365 MCP Server for Claude, and I see no way to revoke it. Am I missing a button?**

You aren't missing anything. **M365 MCP Server for Claude** is the Anthropic connector app behind the remote Microsoft 365 connector for Claude Desktop on 3P. On its **Permissions** page, the **User consent** tab shows permissions granted to individual users, and the Microsoft Entra admin center can't revoke those grants.

To remove a write scope listed on that tab, use Microsoft Graph or PowerShell, following Microsoft's article "Review permissions granted to enterprise applications". The **Revoke permission** action in the admin center is for the **Admin consent** tab, which holds the permissions approved for the whole tenant.